`pinterest-insights` reads Pinterest analytics, top Pins and trends through MakeBox for Pinterest and explains them plainly. It is one component of the MakeBox for Pinterest plugin in the Claude marketplace. The plugin's listing sets a limit on those explanations: they come "without forecasts or promised results". The component reads and explains the data and does not predict how Pins will perform.